Consumption per task on Claude Enterprise varies with the surface a member uses. A single chat exchange involves less background work than a task in which Claude carries out many steps by itself, so the multi-step kind tends to use more tokens, the chunks of text that consumption is counted in. The surfaces that work this way are called agentic surfaces, and they are Cowork and Claude Code.